# Code review: host-side tool handlers for a Claude Managed Agent

This Python code comes from the Claude Cookbook fraud-review agent on Claude Managed Agents and MongoDB Atlas (published June 22, 2026). It runs in the host application, never in the agent's sandbox. `coll` is the transactions collection, and the `tool_*` functions do the `pymongo` work.

```python
reranker = (
    (lambda q, ds, top_k: rerank(q, ds, client=ai_client, top_k=top_k))
    if (ENABLE_RERANK and ai_client)
    else None
)

def _hybrid(inp):
    return tool_hybrid_search_similar_frauds(
        coll,
        inp["transaction_id"],
        inp.get("k", 5),
        enable_rerank=ENABLE_RERANK,
        reranker=reranker,
    )

HANDLERS = {
    "verify_mandates": _verify_mandates,
    "get_transaction": lambda inp: tool_get_transaction(coll, inp["transaction_id"]),
    "hybrid_search_similar_frauds": _hybrid,
    "detect_fraud_ring": lambda inp: tool_detect_fraud_ring(coll, inp["account_id"]),
    "record_decision": _record,
}
```

**Five entries for six tools.** `HANDLERS` maps each data tool's name to a function that accepts the tool input. The sixth custom tool, `escalate`, is missing on purpose: a call to it pauses for a human reviewer, so there is no database function to dispatch to.

**Required and optional inputs are read differently.** Required fields such as `transaction_id` are indexed directly, while optional ones go through `inp.get(...)` with a fallback. `_hybrid` asks for 5 precedents when `k` is absent. `_record`, the wrapper that persists a decision, falls back to 0 for `confidence`, an empty list for `risk_factors` and False for `escalated`.

**The reranker can be `None`.** Reranking reorders the precedents returned by hybrid vector and full-text search. Two things must hold before the function is built: `ENABLE_RERANK` is set and an `ai_client` exists. If either is missing, `reranker` is `None` and the search keeps its top `k` candidates without reranking.